**`schema_enforcement_failed` and manual retries**

`schema_enforcement_failed` tells you, on models later than Claude 5.5, that a Claude API response missed its structured outputs schema. The Claude SDK sends no automatic retry at this stop reason, so the resend has to come from your own code after you discard the response. Trying again is reasonable: the request is valid and can succeed. One caution applies to requests with server tools. They might already have run in the failed attempt, and they can run again.